Missing thinking text in a Claude Haiku 5.5 response is expected behavior and does not signal a fault: the default for this model is to leave that text out. A developer who wants to read or show an account of the model's reasoning can opt in to summaries on the Claude API. The value to set is `display: "summarized"`.